If sign-in to Claude Desktop is blocked by a configuration error, the diagnostic report shows the error, and one possible cause is a bad value in a device policy. Earlier versions of the app ignored such a value, but v1.49585.0, released 2026-09-08, made it stop sign-in. The policy concerned is "Required organization".